Anthropic's Admin API, the programmatic way to manage members, workspaces, invites and API keys on Claude Platform, serves Claude Console organizations and Claude Enterprise organizations. It is not available to organizations on the claude.ai Team plan. That exclusion applies to the Team plan organization itself: when the same company also has a Claude Console organization, the Admin API can be used with that Console organization.